A solo developer building an online shop has set Claude Code to work with few interruptions, and he assumes it will now order paid videos as freely as it edits files. The QuickDesign skill in the anthropics/claude-plugins-community repository says otherwise.

The setting he turned on is auto mode, which the skill describes as telling Claude to "minimize interruptions, prefer action over planning". According to the skill, auto mode is optimized for low-cost, reversible work such as file edits, research and planning. It does not bypass the skill's paid-generation gates, the checkpoints placed before credits are spent, and on cost-bearing actions the skill takes precedence. In practice, Claude still shows him the full plan summary before launching a generation; what auto mode removes is the wait for his "go", not the plan.